# Decision guide: should the next `reloadPlugins()` call repeat `addPlugins`?

In the TypeScript Agent SDK, `reloadPlugins({ addPlugins })` brings new plugin folders into a running session (Agent SDK v0.3.301 or later, Claude Code v2.1.301 or later). Whether a follow-up call should name the same folders depends on how the first call ended.

| Outcome of the first call | Is the folder in the session? | Repeat it in `addPlugins`? |
| :- | :- | :- |
| Resolved, folder in `result.plugins` | Yes | No |
| Rejected | No | Yes |
| Resolved with `held: true` | No | Yes, without `holdOnCacheImpact` |
| Resolved without `held: true`, folder doesn't exist or its plugin failed to load | Yes | No |

**The folder loaded.** It remains part of the session, and later `reloadPlugins()` calls reload it alongside the other plugins.

**The call rejected.** Nothing from the list was added, so the retry must carry the folders. If the cause was a relative path or malformed entry, the `disableSideloadFlags` managed setting, or a failed sandbox rebuild, the session's earlier plugins are kept.

**The reload was held.** The `holdOnCacheImpact` option holds a reload that would invalidate the conversation's prompt cache. A `held: true` result means the folders weren't added. To accept the cache impact, send the same `addPlugins` list and drop `holdOnCacheImpact`.

**The folder was absent or broken.** It is missing from `result.plugins`, and `result.error_count` is `1` or higher. The session keeps the folder anyway. Repair it, then call `reloadPlugins()` without listing it in `addPlugins`.